A content lead at a cybersecurity vendor is asked how a LinkedIn post and a formal proposal can both be on-brand when they read so differently. The guideline template of the Brand Voice plugin, which Tribe AI built for Claude Cowork, states the principle this way: "Voice is constant. Tone flexes by context." Its Tone-by-Context Matrix is a table showing how tone moves along three dimensions: formality, energy and technical depth. Each row is a context with a setting for all three and a key principle. The matrix covers eight contexts: cold outreach, discovery calls, demo/presentation, enterprise proposal, follow-up email, social media, customer success and internal comms. The post and the proposal fall in different rows, so their formality, energy and depth differ while the voice behind them stays the same.